**Are the version and beta headers mandatory for the Claude API's telemetry destination test call?**

Both are optional. The beta endpoint `POST /v1/organizations/telemetry_destinations/{destination_id}/test` accepts `anthropic-version`, which is a string, and `anthropic-beta`, which is an array of AnthropicBeta values. With curl, the version header is passed like this:

```bash
-H 'anthropic-version: 2026-10-21'
```

These two headers belong to your request to the Claude API. They are a different thing from the destination's registered headers, which the endpoint attaches to the test span it sends to the destination.